**Unmatched names in an MCP toolset's `configs`**

An MCP toolset's `configs` (`Configs` in C# and Go) holds per-tool entries identified by tool name. In Claude Managed Agents on Amazon Bedrock (beta), a name that matches no tool raises no error. Two consequences follow. A tool that you meant to disable can stay enabled. A call that you meant to hold for approval can run without it when the toolset's permission policy is `auto` or `always_allow`. MCP toolsets default to `auto` where that policy is available.